**Telling one 400 from another**

A nightly job that retires old Claude API environments failed, and the only line in Fatima's log reads "400." As the site reliability engineer on call, she needs more than a status number.

The beta Archive Environment endpoint, `POST /v1/environments/{environment_id}/archive`, lists two specific error codes, and both arrive with HTTP status 400:

- `claude_code_key_creator_not_member`
- `organization_on_hold`

Because they share a status, the status alone cannot separate them. The code is the value of `error.details.error_code` in the response body, so Fatima changes the job to read and log that field whenever a request fails.

These two are not the only possible failures. Any Claude API method, this one included, can also return the general HTTP errors, so her handler keeps a fallback branch for failures that match neither code.